Before building a spreadsheet export of members' spending caps, a data analyst needs to know which columns each row will have.

Each entry in the `items` list of `anthropic_beta_effective_spend_limits`, a data source in the Anthropic Terraform provider (public beta), has nine read-only attributes: `actor`, `amount`, `auto_raise`, `currency`, `period`, `period_to_date_spend`, `scope`, `source` and `spend_limit_id`.

Five of them are strings that fit directly into a cell: `amount` (the effective limit), `currency`, `period`, `period_to_date_spend` (the spend so far in the current period) and `spend_limit_id`. The other four, `actor`, `auto_raise`, `scope` and `source`, are nested attributes with fields of their own, so she has to pick values out of them. Since all nine are read-only, they are values she reads from the report and cannot set there.